**Does the MCP Registry Working Group decide how the protocol behaves at runtime?**

*I think something about how MCP works at runtime should change in the spec. Would the registry folks handle that? They do own a spec.*

They own a different one. The MCP Registry Working Group is responsible for the registry API specification, which defines how a registry exposes server metadata, and for the `server.json` schema that describes servers. Any runtime-related aspect of the Model Context Protocol specification is out of scope for this group. Those aspects are owned by the MCP Core Maintainers and by other working groups, so a runtime proposal belongs with them. `server.json` does describe a server's runtime configuration, but that is catalog metadata and gives the group no authority over protocol runtime behavior.